An incident entry is the default format in `lessons.md`, the incident log of Anthropic's On-Call Kit. Its heading carries a date, a one-line title, a failure-class tag and an incident number or thread link. Four fields follow, and the template calls the last one, the reusable lesson, the reason the file exists.

```
## {{date}} · {{one-line title}} · #{{failure-class-tag}} · {{INC-nnn or thread link}}
- What happened: {{one fresh-reader sentence}}
- Root cause: {{mechanism, with evidence link}}
- Fix: {{what resolved it, who decided}}
- Gotcha / rule: {{the reusable lesson — the reason this file exists}}
```